A welding cell lead has finished rework on a rejected batch and wants the case off the open list. He clicks around the dashboard and finds nothing to edit.

The Quality Register in the Claude for Manufacturing plugin has no in-page editing, and closing an NCR (nonconformance report) is the user's decision. For now, the user tells the skill in plain words, for example *"close NCR-2026-0141"*. The skill sets that row's status to `closed`, records who said so and when, and republishes the page.

One limit matters to him. Closing the row in the register does not close it in the plant's quality system, which the dashboards give the skill no path to write to. The skill is told to say that the NCR itself is closed by whoever owns it, so the lead still has to take that step to the owner.